**The Word document Claude made looks plain in the chat window. Should I tell it to redo the formatting?**

Open the actual file first. Claude's in-chat preview is a simplified version of what it created, so it is not a reliable picture of the finished work. The real file, whether a Word document, a spreadsheet or an artifact, contains formatting, features and design elements that may not show up in the preview. What looks missing may already be there. Review the complete file, and ask Claude for revisions only after you have seen it.